A renamed label, a difference in letter case or whitespace, or a name written in another user's locale can each make a name-based rule in the Claude Office add-in miss, because display names are compared exactly as the labeling client wrote them. The advice in the claude-for-msft-365-install plugin's access-policies command is to prefer GUIDs, to use names only when covering a parent group of labels, and to tell the admin that a rename breaks the match. The identifier type concerned in `access_policies` is `mip_label_name`.